**Q: My self-hosted sandbox worker on Claude Platform on AWS polls with a GET request, so I assumed `GetEnvironment` was enough. Isn't it?**

It isn't. The poll route uses the GET method, but it maps to the IAM action `aws-external-anthropic:ProcessEnvironmentWork`. That action is what lets a self-hosted sandbox worker poll for environment work items, acknowledge them, send heartbeats, stop them, and post results. It authorizes these routes:

```text
GET  /v1/environments/{id}/work/poll
POST /v1/environments/{id}/work/{work_id}
POST /v1/environments/{id}/work/{work_id}/ack
POST /v1/environments/{id}/work/{work_id}/heartbeat
POST /v1/environments/{id}/work/{work_id}/stop
```

`GetEnvironment` handles the other reads, such as `GET /v1/environments/{id}/work/{work_id}` and `GET /v1/environments/{id}/work/stats`. Your worker's IAM principal needs `ProcessEnvironmentWork` for every one of the five routes in the block above, including the poll.